After graduating in one state and moving to another, Aisha keeps missing practice problems because the rule she memorized is not the rule where she will be tested. She needs questions that show her where the two differ. The Law Student Plugin in Anthropic's claude-for-legal repository includes a skill for this:

```
/law-student:bar-prep-questions [subject]
```

It produces bar prep questions in either MBE or essay form. The skill is jurisdiction-aware, covering UBE, NextGen and state-specific bar exams, and it flags the majority/UBE rule versus the rule in the student's own state. That flag addresses Aisha's problem, since it separates the general rule from her state's version. She replaces `[subject]` with the area she wants to practice, such as Evidence. The plugin learns her bar jurisdiction during its first-run interview, `/law-student:cold-start-interview`.